List endpoints of the Claude Tag API return items newest first by `created_at`, and no alternative order exists. The field is `createdAt` in the Java and PHP SDKs and `CreatedAt` in C# and Go. Page size comes from `limit` (`Limit` in C# and Go), with a default of 20. On every list, a value outside 1–100 returns `400`. The API is a beta restricted to Claude Enterprise organizations.